**Spend limits before migrating to the single Enterprise seat**

Organization, group, and individual spend limits deserve a review before a seat-based Claude Enterprise organization (one with legacy Standard and Premium seats) moves to the single Enterprise seat. They are found in Organization settings > Usage. After the move, these limits count all usage, not just usage credits, which are the credits that let members work past a seat's included limits. A limit left at a low value can therefore quickly block users.